"Build AI agents using Claude in Microsoft Foundry" is a Code with Claude session that takes the form of a hands-on workshop. Participants work through three tasks: they provision Claude in Microsoft Foundry, they use Claude Code to connect it to a real MCP (Model Context Protocol) server, and they build a working agent. According to the session description, attendees leave with running code, plus a cupcake to prove it. The session page on claude.com offers a recording to watch.